When someone in the StockPilot workshop tells Claude "I'm done", that phrase is one of the listed cues for starting the hand-in process. The words "submit" and "open a PR" are cues as well, and so is a question about how to share a solution. Each of these is meant to invoke `submit-solution`, the skill in anthropics/cwc-workshops that packages an attendee's agent decomposition and feedback into a pull request (PR).